Taking responsibility for a clinical investigation and initiating it are the two things that identify a particular party to a trial. That party can be a single individual, a pharmaceutical company, a medical device company, a governmental agency, an academic institution, a private organization or some other organization. The protocol template shipped with the clinical-trial-protocol skill in Anthropic's anthropics/healthcare GitHub repository, `FDA-Clinical-Protocol-Template.md`, calls this party the sponsor.